You exported fresh credentials, ran `docker compose run --rm setup`, and the rotation was refused. On a programmatic-access Docker Compose install of an MCP tunnel on Claude Platform (research preview), check one integer: the setup binary will not rotate on an unchanged version number. That number should also survive into later setup runs, which is why it gets edited in `docker-compose.yaml` instead of being supplied as a command-line argument. It is the `setup` service's `--token-version` argument, and a deployment at `--token-version=1` would move to `--token-version=2`.